Casing and call syntax are what change when Claude Enterprise spend limit endpoints are reached from different clients. Snake case appears in Python (`client.beta.organization.spend_limits`) and Rust (`client.beta().organization().spend_limits()`). Camel case appears in TypeScript (`client.beta.organization.spendLimits`), Java (`client.beta().organization().spendLimits()`) and PHP (`$client->beta->organization->spendLimits`). C# and Go capitalize every segment after the client: `client.Beta.Organization.SpendLimits`. The `ant` CLI uses colons and a hyphen, as in `ant beta:organization:spend-limits`. Every one of these beta paths leads to the Spend Limits API.